**`claude/code_review` and automatic reviews under Claude Approvals**

`claude/code_review` is the classifier to name in `.claude/approvals.yml` to keep Code Review's automatic reviews under a Claude Approvals policy. List it under `advisory`, or read it in an `if`, in a rule that matches the files you want reviewed. If a rule that names a classifier has an `if` or is in observe mode, give the rule a `verdict`.

```yaml
  - purpose: "Review source changes."
    paths: ["src/**"]
    advisory: [claude/code_review]
```